**My self-hosted Claude Managed Agents sandbox container vanished**

*I thought each session kept one container alive the whole time. I came back from a break, ran `docker ps --filter label=cma-server.sandbox`, and got nothing. Did my session crash?*

An empty list doesn't mean that. On the Docker Compose stack, a sandbox container shuts down about a minute after the agent's turn ends. When the session receives its next message, a new container starts.

To catch one running, leave the chat open and ask the agent to do something, such as running `hostname` with the bash tool. While it replies, list the containers from another terminal:

```bash
docker ps --filter label=cma-server.sandbox
```